**`remote.defaultEnvironmentId` with a `ccpool_` ID**

`remote.defaultEnvironmentId` in Claude Code can hold a self-hosted environment ID, which starts with `ccpool_`, but that value takes effect only from user settings, managed settings, or the `--settings` flag. Claude Code ignores it in a repository's project or local settings. The restriction keeps a checked-in file from steering cloud sessions onto a self-hosted environment you didn't choose. To see which value Claude Code ignored, run `/remote-env`.